**How long are Activity Feed records kept?**

*Retention on Compliance API activities? Our audit horizon is longer than six years.*

Records in the Claude Compliance API Activity Feed are retained for 6 years, and Anthropic controls that period. Your horizon exceeds it, so on-demand retrieval from the API won't cover the full span.

When a legal-hold or audit horizon runs past 6 years for activity metadata or for local session transcripts (transcripts of sessions on users' machines), export the Activity Feed pages and those transcripts to an archive you own. Do it as you ingest them, so that the copy builds up alongside your normal pipeline.